"It might come in handy someday" is the argument a product manager at a coworking-space company makes for giving the new office assistant internet access. The assistant's brief is loose: help members' admins with whatever comes up.

For agents built with Claude Managed Agents (beta), the deciding question is whether the job, as described, needs the web. Only then should `enabled` be set to true on the `web_fetch` or `web_search` tool. A general-purpose or open-ended brief like this one does not qualify, so both tools stay disabled, and the developer tells the product manager how to switch them on. In the Java SDK:

```java
.addConfig(BetaManagedAgentsWebFetchToolConfigParams.builder().enabled(false).build())
.addConfig(BetaManagedAgentsWebSearchToolConfigParams.builder().enabled(false).build())
```

An agent whose described task is checking competitors' published desk prices would be a case for setting `enabled` to true.